**Q: I've been playing a WAV file into meetings through a virtual mic built on the Zoom Meeting SDK for Windows, and the sound glitches. My hunch is the sample rate and that 48 kHz would clear it up. Does that sound right?**

That hunch matches the Zoom plugin's send-raw-data guide. For a virtual microphone in the Zoom Meeting SDK for Windows, the guide lists a wrong sample rate as the cause of audio glitches and gives 48000 Hz as the rate to use. The same guide's format notes list 8000, 16000, 32000, 44100 and 48000 Hz as the sample rates for signed 16-bit little-endian PCM audio, but 48000 Hz is the one it prescribes when glitches appear.